# Comparing the Inline Markers of Claude for Law School Clinics

The skills in Claude for Law School Clinics (the `legal-clinic` plugin in Anthropic's claude-for-legal repository) mark their output inline, letting students and supervising attorneys separate what the scaffold asserts from what it is uncertain about. All the markers prompt verification and nothing marked counts as trusted, yet each asks for a different response.

| Marker | Where it appears | What it signals |
|---|---|---|
| `[UNCERTAIN: specific reason]` | memo, intake, status, draft | The skill is genuinely unsure: a minority rule, debatable issue or unfamiliar jurisdiction |
| `[VERIFY: claim — check source]` | heavily in research-start, draft, status, memo | A likely but unverified citation, local rule format or rule statement |
| `[RESEARCH NEEDED: ...]` | memo scaffold | The rule statement is a research gap, not a conclusion |
| `[STUDENT ANALYSIS: ...]` | memo scaffold | The application is blank by design |
| `[STUDENT CONCLUSION: ...]` | memo scaffold | The conclusion is blank by design |
| `[FACT NEEDED: ...]` | draft scaffold | A required fact is missing from the case notes |
| `CHECK WITH [PROFESSOR] BEFORE SENDING` / `BEFORE FILING` | "configurable flags" supervision mode | The output concerns a flagged topic |

The first two qualify something the skill has said. With `[VERIFY]`, the student must confirm the claim before relying on it.

The next four mark something left out, and the remedies differ. A research gap is filled after running `/research-start`. The analysis and conclusion are left for the student to reason out. A missing fact has to be obtained by the student, with no guessing.

The last label concerns supervision. It belongs to the mode that uses flags and informal review, and it is distinct from the supervisor-review-queue skill, which is active only if the professor chose the formal review workflow.